**Q: Which Claude subscriptions come with credits for the API, and is it a one-time bonus?**

Three plans were named in the release notes of October 7, 2026: Claude Max, Claude Ultra, and Claude Team. The announcement said these plans now included API credits, and it described them as monthly, so they aren't a single sign-up bonus. The credits are something you claim, and Anthropic's guide titled "API credits for Max, Ultra, and Team plans" explains how. If you formed your view of these plans before that date, update it to include the monthly API credits.